**Fast Claude 3.5 Haiku or distilled Claude 3 Haiku: which did Anthropic suggest for what?**

In its December 3, 2024 announcement, Anthropic positioned Claude 3.5 Haiku with latency optimization, powered by AWS Trainium2 chips, for general use cases. It positioned distilled Claude 3 Haiku for high-volume, repetitive use cases; "distilled" means the model had knowledge transferred to it from Claude 3.5 Sonnet. Anthropic framed the two as expanded options for developers seeking the optimal balance of price, performance and speed. Both were available in preview in Amazon Bedrock starting that day, and developers were directed to the Amazon Bedrock console to get started.